**What sort orders does the Compliance API remote sessions list support, and why can't I use `order_by=updated_at` with my user filter?**

The `order_by` parameter of `GET /v1/compliance/apps/sessions/remote`, which lists Cowork sessions running in Anthropic-managed cloud environments, has two values. The default, `created_at`, puts the newest sessions first. The other, `updated_at`, puts the least recently active sessions first.

Sorting by `updated_at` is restricted. Every page request must include `updated_at.gte` or `updated_at.gt`, and on the first page that time must fall within the last 30 days. The only other filter allowed is `organization_ids[]`, which rules out `user_ids[]`, `project_ids[]` and the `created_at` range parameters. To keep your user filter, stay with the default order.